**Q: Who decides what fast mode costs when we use the Google managed version of Claude on Google Cloud?**

Google Cloud sets those prices. Claude Models on Google Cloud (Google managed) gained fast mode for Claude Opus 5.6 on December 21, 2026. Fast mode returns output faster and is billed at premium pricing, so look to Google Cloud's rates when you estimate the cost.

To enable it, add this field to a Messages API request for Claude Opus 5.6:

```json
{
  "speed": "fast"
}
```

The separate Claude Models on Google Cloud (Anthropic managed) offering received fast mode for Claude Opus 5.6 on the same day, and it uses the same `speed: "fast"` setting.